A backend developer has just moved her team's shopping assistant from the Messages API runtime to the Agent SDK runtime in Anthropic's commerce-agents repository. She wants it to run on her company's cloud account and keeps searching for the place to hand in a cloud client object, as she did before.

That place does not exist on this path. The Agent SDK runtimes construct no HTTP client. The `claude-agent-sdk` package starts the Claude Code CLI, and the CLI selects the deployment platform from its environment variables. Choosing AWS Bedrock, GCP Vertex AI, Microsoft Foundry or an in-house gateway therefore means setting variables such as `CLAUDE_CODE_USE_BEDROCK=1`, `CLAUDE_CODE_USE_VERTEX=1`, `CLAUDE_CODE_USE_FOUNDRY=1` or `ANTHROPIC_BASE_URL` in `options.env`. The `client=` argument she remembers belongs to the Messages API runtimes, `ShoppingAgent` and `MerchantAgent`.